**Commit** is the Tres Finance term for the step that pulls on-chain data into the platform. It applies to the wallets already onboarded to the org, and it works by running the platform's data-collection pipeline for each of those wallets. In the TRES Finance plugin for Claude Code, the skill tres-data-collection-commit is the one that triggers a Commit. Depending on the user's choice, the run collects either transactions and balances or balances alone.